**Researching an industry or finding insights in AI tools**

Industry research inside an AI app is covered by `get_industry`, `get_industry_report` and `get_industry_segments`. For insights there is a plural tool, `fetch_insights`, and a singular one, `fetch_single_insight`, and an individual report has `fetch_single_report`. These six tools come from the Speeda connector, the Claude marketplace listing that delivers Speeda's business intelligence on companies, industries and markets to AI apps and tools.